At the end of the school year, a counselor wants to clear out old conversations with Claude and is about to file a help ticket to get it done. With Claude for Teachers she can do it herself: users control their conversations and can delete chats from their dashboard at any time.

Her district's procurement lead has a larger version of the question, which is what happens to everything if the district stops using Claude. In that case Anthropic hands the district's data back when the district requests it, and Anthropic's own copies are deleted within 30 days. The exception is data that the law requires to be retained.

While a district's organization is active, its admins can also delete any member's data through the Compliance API when district policy requires it.